**Code review: an advisor ported from the Messages API to Claude Managed Agents**

A pull request moves an advisor, a model consulted mid-turn for guidance, from the Messages API server tool `advisor_20260301` to Claude Managed Agents (beta), using the Python SDK. The submitted block is wrong:

```python
# Incorrect
multiagent={
    "type": "multiagent_20261001",
    "advisor": {"type": "enabled", "model": "claude-opus-5-6", "max_uses": 3},
}
```

**Comment 1: drop `max_uses`.** The Managed Agents `advisor` member has no `max_uses`, and no `max_tokens` or `caching` either.

**Comment 2: delegation is still enabled.** The description says that this agent implements features by itself, but `subagents` and `workflows` default to on. Disable both. An advisor needs no roster of subagents to function. The corrected call:

```python
agent = client.beta.agents.create(
    name="Backend engineer",
    model="claude-sonnet-5-6",
    system="You implement backend features end to end.",
    multiagent={
        "type": "multiagent_20261001",
        "advisor": {"type": "enabled", "model": "claude-opus-5-6"},
        "subagents": {"type": "disabled"},
        "workflows": {"type": "disabled"},
    },
)
```

**Comment 3: the result handler needs rewriting.** The old client looked for `advisor_tool_result` blocks. Managed Agents delivers advice through thread events.

**Comment 4: skip the planned roster entry.** The description also proposes listing an agent called `anthropic.advisor` once subagents are added. An enabled advisor reserves that name, so listing an agent with it returns a 400. The entry is also unnecessary, because the advisor never belongs in `subagents.predefined_agents` or `workflows.predefined_agents`. It keeps working from its own member if a roster is added later.